**Turn three skipped the model that was asked for**

On turn two of a chat, a safety classifier declined the request and the Claude Messages API reran it on a fallback model. Ten minutes later, turn three can go to the fallback model with no attempt on the requested one. The API may route the conversation this way for about 1 hour, since an attempt on the first model would likely be declined again. Server-side fallback (beta) calls this behavior sticky routing.